Mei, a platform engineer at a game studio, is working out which addresses each internal tool should admit. The studio routes Claude's outbound calls through a proxy that it runs itself, so she assumes every request will show up with a studio address and plans the rules that way, GitHub included.

The assumption is only partly right. The studio's Claude Tag sessions run behind a self-hosted Agent Proxy, and the requests that this proxy forwards do come from the studio's own network. Some requests are an exception: GitHub traffic that the proxy relays, for example, still comes from Anthropic's network. Mei should therefore plan for two origins. Calls that the proxy forwards to the build service arrive from studio addresses, while relayed GitHub traffic arrives from Anthropic's side.